# Retrospective: prompts found in a team's log viewer

This is an illustrative review of a logging mistake in a Python service that calls Claude through the Anthropic Python SDK.

**What happened.** While chasing a failing call, an engineer added one line to the service's startup script:

```bash
export ANTHROPIC_LOG=debug
```

The bug was fixed, and the line stayed. Days later, a colleague browsing the shared log viewer saw the full text of the service's prompts.

**Why it happened.** The SDK logs through Python's standard library `logging` module, and the `ANTHROPIC_LOG` environment variable switches that output on. It accepts two levels:

| Value | What is written |
| --- | --- |
| `info` | A line for each request |
| `debug` | The same, plus request bodies |

Prompts are part of the request body, so `debug` put them in the logs. Debug output can include credentials as well, which is why it has to stay private. The team therefore reviewed the affected logs for credentials.

**What changed.**

1. The startup script now sets `ANTHROPIC_LOG` to `info`, which still shows each request.
2. The `debug` level is used only where the resulting logs remain private.
3. The application now registers an OpenTelemetry tracer provider. With a provider registered, the SDK emits a span (a trace record) for every request that it sends, and the team forwards those spans to its observability platform.